The `model` field in the JSON body selects which Claude model a token count is made for when calling the beta Token Count API on Google Cloud (Google managed). The URL does not carry the model's name. After `publishers/anthropic/models/`, the path holds `count-tokens:rawPredict`, so the Claude model has to be named in the body, as `claude-opus-5-5` is here:

```json
{
  "anthropic_version": "2026-10-21",
  "model": "claude-opus-5-5",
  "messages": [{"content": "Hello, world", "role": "user"}]
}
```